A pull request at a kayak manufacturer deletes the HMAC check from the service that approves staff requests to Claude. Its description reads: "Firewall now handles this." The firewall admits only `160.79.104.0/21` and `153.61.216.0/21`.

The deletion should be rejected. The service is an AI security server for Inference hooks, a Claude Enterprise-only feature that sends signed requests and expects allow or deny verdicts. Those two blocks are the correct source addresses, but Anthropic egress traffic unrelated to Inference hooks leaves from them as well. An allowlist narrows exposure and cannot replace signature verification.

The check to keep is an HMAC-SHA256 over `{webhook-id}.{webhook-timestamp}.{raw body bytes}`, compared in constant time against the `v1,<base64>` values in `webhook-signature`. The key is the signing secret after its `whsec_` prefix, decoded with standard base64. The server also rejects timestamps more than 5 minutes from its clock.